**Timeouts, audit logs, and result validation in MCP**

Placing a time limit on tool calls, keeping a log of tool usage for audits, and checking each result before the language model receives it are recommended security practices in the Model Context Protocol (MCP). Honoring the `$ref` resolution requirements belongs on the same list whenever a tool's inputs are checked against its `inputSchema` or its outputs against its `outputSchema`. MCP version 2026-07-28 states all four with the keyword SHOULD and assigns them to the MCP client.